**Q: Any Claude Academy course specifically about tool use?**

There is one: "Tool use with the Messages API". It is listed under "Learn more" on Claude Academy's page for Claude Platform, Anthropic's offering for building Claude into your own products, and it has 9 lessons and 1 quiz. Tool use also appears as one topic inside the much larger Building with the Claude API course, which has 67 lessons, but if tool use with the Messages API is the only thing you want to study, the dedicated 9-lesson course is the focused choice.